At two in the morning, an on-call engineer for a food delivery app is coordinating an outage in a Slack channel. Someone asks which part of the code handles failed payments, and he does not want to abandon the conversation to hunt through another application for the answer.

CodeRabbit, the Claude-powered code review platform in the Claude Marketplace, brings codebase understanding into Slack itself. Its listing describes this as bringing code intelligence into a team's workflow without switching tools. Incident response, the engineer's case, is one of four activities named. The other three are planning, review and ticket triaging, which is the sorting of incoming issues. The same Slack access to codebase understanding thus covers his daytime work as well as the outage.